**Some threads show an agent name and system prompt that nobody on my team ever created, and there's no ID to look up. Where do these come from?**

They come from agents defined on the fly by a dynamic workflow or by the coordinator. In Claude Managed Agents (beta), the `SessionThread.agent` of such a thread has the `inline` form. It is the session agent's config with three fields removed (`id`, `version` and `multiagent`) and with its own `name`, `description` and `system`. That explains both the unfamiliar prompt and the missing ID.

Ordinary threads differ: their `agent` is a resolved snapshot that does include `id` and `version`. Code that joins threads to your stored agents by `agent.id` has to handle inline threads separately, along with advisor threads, whose `agent` is only `{"type": "advisor", "model": ...}`.